**Q: Before I sit down with the Linear and Claude Managed Agents example, what should I have installed or have access to? I'd hate to get halfway and discover I'm missing a permission.**

The Linear × Claude Managed Agents quickstart in anthropics/claude-quickstarts has five prerequisites. You need Bun, and you need the `ant` CLI at version 2.0 or later, which installs with:

```bash
brew install anthropics/tap/ant
```

You also need a public HTTPS tunnel such as ngrok, and admin rights on a Linear workspace. The last item is Anthropic auth, which you can satisfy by running `ant auth login` once or by using an API key from platform.claude.com. On the library side, the project requires `@anthropic-ai/sdk` ≥ 1.0.0.